A team lead for sales development at a cybersecurity training firm manages two moving parts every day: who is placed in which outreach campaign, and which follow-up to-dos are still open. She asks whether both can be handled from a conversation with Claude.

The Unify plugin for Claude lists tools for each. A sequence is a series of outreach steps, and an enrollment is a prospect's place in one. The sequence tools are `create_sequence_enrollment`, `get_sequence_enrollment`, `delete_sequence_enrollment`, and `delete_sequence`. The names of the two deletions differ in scope: one targets an enrollment and the other a sequence.

For the to-dos, the task tools are `create_task`, `complete_task`, and `delete_task`. Completing and deleting are separate tools. Unify's Claude marketplace listing also suggests asking about finished work: "Show me the breakdown of tasks completed by reps over the last 30 days."